A bootcamp instructor is preparing a handout on a step-by-step workflow for coding agents, and she needs the exact name of the skill for each step so that students pick the right one. In Harness Loop by Thinh Le, a plugin in the Claude plugin marketplace, there are five stage skills, numbered in the order of the loop. Stage 1 is harness-ui-design, which is conditional and applies to user-facing interface work. Stage 2 is harness-tech-design, used before implementation. Stage 3 is harness-write, used to implement slices from a settled technical design. Stage 4 is harness-review, which comes after implementation and before verification. Stage 5 is harness-verify, used after review and per slice as slices land. Her handout follows the stage numbers, so harness-ui-design appears first and harness-verify last.